**How old is the Tool Annotations group's charter?**

*I thought MCP's tool annotations group was chartered in March 2026, since that's the date in the address of the blog post about it. Is that right?*

Not quite. The initial charter of the MCP Tool Annotations Interest Group was dated 2026-04-20 (April 20, 2026). The March date you noticed, 2026-03-16, is in the URL of "Tool Annotations as Risk Vocabulary", the blog post that frames the motivation for the group's work.

The charter describes an Interest Group that explores the role of tool annotations in the Model Context Protocol ecosystem. It names Sam Morrow of GitHub and Robert Reichel of OpenAI as facilitators for the initial term, and it limits the group to recommendations, leaving specification changes to the SEP process.